History separates the two inactive link states in the Claude Platform OAuth beta. Take two user profiles, neither with an active connection to your app. One belongs to a customer who linked earlier and whose connections have all ended since. The other has never been linked to the app. In the Claude Console they read **Unlinked** and **Not linked**, in that order. In the response of `GET /v1/user_profiles/{id}`, `connection_status.type` is `disconnected` for the formerly linked customer and `not_connected` for the one who never linked.